Status 429 and type `rate_limit_error` are identical whether an organization hit a Claude API rate limit or reached its monthly spend cap, so neither value identifies the cause. The Messages API separates the two by adding `"details": { "error_code": "enforced_spend_limit_reached" }` to the spend-cap error, whose message opens with "You have reached your API usage limits". Some APIs, Claude Managed Agents among them, send this 429 without a code. More generally, when one `type` spans several causes, the specific one may be named at `error.details.error_code`.